A graduate student uses an SSH session in Claude Desktop to build a results dashboard on his lab's server, and he wants to view it in his own browser. Desktop keeps port forwarding off on its connection, so he forwards the port from a terminal on his laptop with `ssh -N -L 3000:localhost:3000 devbox`. The lab's server listens for SSH on an unusual port and expects a particular key.

The forwarding command accepts both. He passes the SSH port with `-p` and the key with `-i`:

```bash
ssh -N -L 3000:localhost:3000 -p 2222 -i ~/.ssh/lab_key devbox
```

If `ssh` then prints `open failed: administratively prohibited`, the fix belongs on the server. He asks the machine's administrator to enable `AllowTcpForwarding` in `sshd_config`.